Set-aside tasks in a measured latency search are eval tasks reserved for the final re-run, the fresh pass that produces the reported numbers for a Claude workload. Tasks are set aside on one condition: both sets, the one used during the search and the one reserved, must keep enough tasks for the chosen percentile. When that condition fails, the final re-run is a fresh pass over the same tasks, and the report states this.